A backend developer has an agent producing a document inside a cloud container. She needs that file on her own computer and asks where the agent should save it so that her app can fetch it.

Anthropic's "Ship Your First Managed Agent" workshop shows the answer for Claude Managed Agents. Anything the agent writes under this directory comes back through the Files API:

```
/mnt/session/outputs/
```

The workshop calls these files session outputs: the agent writes and runs code in its container, and the files it produces are downloaded through the Files API. Part 4 of the workshop uses this path for a postmortem PDF. After the user asks the agent to write the PDF, a download button appears under the chat in the Streamlit dashboard.